**A stored build that cannot be promoted in a scanning organization**

Being stored does not make a plugin version eligible to go live. In a Claude Enterprise organization with content scanning turned on, only versions that members can be served are accepted, so a release job should handle two rejections: `400 scan_failed` and `409 scan_pending`. A `503` is different, normally a passing fault such as a scan result that is unavailable. If it keeps recurring, pick another version or reach out to support. These responses come from the Plugins API's served-version change, `POST /v1/organizations/plugins/{plugin_id}`.